**Q: My counterpart's Claude for Government tenant Readiness page has a card listing organizations, and mine doesn't. Is something broken?**

Probably not; the layout depends on how many active organizations the tenant has. With exactly one active organization, the checks from that organization's own Readiness page are merged into the list that holds the tenant-level checks. Once a tenant has two or more active organizations, the Readiness page in the tenant admin portal shows a card with an entry for each. An entry either reads **Ready** or names the step that is blocking that organization.